**Is access on a Claude Compliance Access Key all-or-nothing?**

*Coming from tools where one token opens everything. Does a compliance key in Claude Enterprise work that way?*

No. When you create a Compliance Access Key in claude.ai, you select one or more scopes, and four are available:

- `read:compliance_activities` reads the Activity Feed.
- `read:compliance_user_data` reads chats, messages, files, projects, session metadata and transcripts, organization users, user preferences, and group members.
- `delete:compliance_user_data` deletes user chats, files, projects, and code artifacts.
- `read:compliance_org_data` reads organization metadata, effective settings, and Security posture.

Choose the smallest combination that your integration needs to do its job. Decide before you click **Create**, because the scopes can't be changed once the key exists.